Section 10.1.6, "Safety Oversight", of the FDA/NIH clinical protocol template in Anthropic's clinical-trial-protocol skill states that appropriate safety oversight should be used for each trial. This could include a Safety Monitoring Committee (SMC), a Data Safety Monitoring Board (DSMB), a Safety Assessment Committee, and/or an Independent Safety Monitor (ISM). The template calls independent oversight an important component for ensuring human subjects' protection and data integrity, and says it should be considered for each study.